**Q: Quick check: the computer toolset's pause action is measured in seconds and tops out at five minutes?**

Correct on both points. The `wait` action in the Claude Messages API computer toolset waits for a specified duration. Its input type, `ComputerWaitInput`, has a `duration` number expressed in seconds, with a maximum of 300, which is five minutes.

```json
{ "duration": 10 }
```

That input asks for a ten-second wait. The call is a `ComputerWaitToolUseBlock`, whose `name` is `"wait"` and whose `toolset_name` is `"computer"`. The `hold_key` action has the same 300-second ceiling on its own `duration` field.